**A `running` status doesn't prove that your answer took effect**

Seeing a thread move to `running` and back to idle after you answer a call doesn't show that the answer reached the call. In Claude Managed Agents with async tools (beta header `managed-agents-2026-04-01`), that status sequence can also follow an answer that came too late. If the server had closed the call first, by writing an error result for it, your answer leaves the call unchanged.